**Q: My plugin's MCP server depends on `esbuild`, which has an install script. Is that a dealbreaker for pinning with an npm lockfile in the Claude plugin directory?**

Not at `esbuild` 0.18.20 or a later stable version. The npm lockfile form, used by organizations with Verified status, disallows packages with install scripts apart from six exceptions. Each is allowed at the stable version listed or later, with its optional packages in the lockfile:

- `core-js` 2.6.12
- `core-js-pure` 3.26.0
- `esbuild` 0.18.20
- `fsevents` 2.3.2
- `protobufjs` 7.2.5
- `sharp` 0.33.5

Check one more thing in `package-lock.json`: no package may bundle other packages or ship its own lockfile, shown by `bundleDependencies` or `hasShrinkwrap` in its entry. If one does, pin a version without them or ship the code in the plugin.